**Dynamic workflows in Claude Code's agent harness design**

Dynamic workflows are what the Claude Code team uses to orchestrate many subagents at once. A subagent is a specialized agent spawned for a focused subtask, and subagents are among the Claude Code capabilities available in the Claude Agent SDK. The team's use of dynamic workflows is described in a blog post on agent harness design, published at https://claude.com/blog/a-harness-for-every-task-dynamic-workflows-in-claude-code.